**A "no thinking" toggle for Opus 5.5?**

*Product wants a switch in our app: reasoning off for quick questions, or at least a small token allowance for it. Backend is TypeScript on the Claude API, model is Claude Opus 5.5.*

Neither option can be built with the `thinking` parameter on that model. Claude Opus 5.5, Claude Opus 5.6 and Claude Sonnet 5.6 accept adaptive thinking and nothing else. A request that sets thinking to `disabled` gets a 400, and so does one that includes `budget_tokens`. The accepted setting is:

```typescript
thinking: { type: "adaptive" },
```

Removing the field doesn't work as an off switch either, since Opus 5+ and Sonnet 5+ use adaptive thinking when `thinking` is omitted. The `{type: "enabled", budget_tokens: N}` form belongs to older models.